"Validate tool calls" is a setting of inference hooks, the Claude Enterprise feature that sends every prompt to a server the organization hosts for a policy check. With the setting on, Claude also sends tool calls to that same server, and it does so before the tool calls run. Sending tool calls ahead of execution depends on this setting being turned on.